**Two fixes for interfaces and classes built on a Claude message type (TypeScript SDK v1)**

If an interface or class that derived from the Claude API request message type stops compiling after the move to `@anthropic-ai/sdk` v1 (API version `2026-10-21`), there are two ways forward. When the type must cover every role, swap the interface for an alias such as `type StoredMessage = Anthropic.MessageParam & { id: string };`. When it only ever holds one role, name that role's type, for example `UserMessageParam`. The cause is that `Anthropic.MessageParam`, previously one interface, became a union in v1, and a union cannot be extended by an interface or implemented by a class.